**"No active alerts" is not a tool failure**

A state with no active weather alerts is a valid answer, so the Rust weather server in the 2026-07-28 Model Context Protocol (MCP) tutorial does not report it as an error. The client gets an empty array as structured content and the message "No active alerts for this state." Incomplete alerts are also tolerated: a missing event, area or severity becomes "Unknown", a missing description becomes "No description available", and missing instructions become "No specific instructions provided". This handling, done with `unwrap_or_else`, belongs to the `get_alerts` tool:

```rust
let props = feature.properties;
Alert {
    event: props.event.unwrap_or_else(|| "Unknown".into()),
    area: props.area_desc.unwrap_or_else(|| "Unknown".into()),
    severity: props.severity.unwrap_or_else(|| "Unknown".into()),
    description: props
        .description
        .unwrap_or_else(|| "No description available".into()),
    instructions: props
        .instruction
        .unwrap_or_else(|| "No specific instructions provided".into()),
}
```